A team that wants its uploaded Agent Skills kept away from other teams on Claude Platform should give them a dedicated workspace and call them solely with keys scoped to it. Adding a user or service account to one particular workspace does not confine them to it. Service accounts, all of them, and users whose organization role allows API access can additionally use the Default Workspace, which makes it the wrong home for custom Skills that must remain apart.